**Statelessness and prompt caching in the Claude API**

Anthropic's Messages API is stateless: Claude cannot see the conversation history of earlier turns. This puts a recurring job on the agent harness, the software scaffolding around a model (the loop, tools, context management and guardrails). At each turn, the harness has to package the new context together with all past actions, the tool descriptions and the instructions, and send the whole thing to Claude.

Much of each request therefore repeats the one before it, and prompt caching takes advantage of that. Caching is based on set breakpoints. The Claude API writes the context up to a breakpoint into the cache, and it checks whether the context matches any prior cache entries. Cached tokens cost less than base input tokens, so Anthropic's article "Agent Harness Design: 3 Patterns for Harnessing Claude's Intelligence" (April 2, 2026) recommended designing the harness to maximize cache hits.

Three of the article's principles concern the layout of the request itself.

The first is "static first, dynamic last." Requests are ordered so that stable content, such as the system prompt and tools, comes at the start.

The second is "messages for updates." When Claude needs new information partway through, the harness appends a `<system-reminder>` in the messages and leaves the prompt unedited.

The third is "update breakpoints." In a multi-turn application such as an agent, the breakpoint should be moved to the latest message so that the cache stays up to date. Anthropic recommends auto-caching for this.